**Troubleshooting: is your model on the async tools list after a platform move?**

*Situation.* An agent built on the Claude API uses async tools, the Messages API feature that lets a slow tool call stay open while Claude continues working. You are moving it to another platform with the same model and need to know whether the feature carries over. It may not, since only select models support async tools and the lists vary by platform.

*Moving to Microsoft Foundry.* Find out who hosts the deployment. Microsoft Foundry (hosted on Anthropic) supports the same 14 models as the Claude API, and so do both Google Cloud options, Anthropic managed and Google managed. Microsoft Foundry (hosted on Azure) has only seven: Claude Opus 5.5, Claude Opus 5, Claude Opus 4.8, Claude Sonnet 5.6, Claude Sonnet 5.5, Claude Sonnet 5, and Claude Haiku 5.5. An agent on Claude Opus 5.6 or on any Fable or Mythos model has no async tools support there. Switch to one of the seven, or use the Anthropic-hosted option.

*Moving to Amazon Bedrock (bedrock-runtime).* Check the model first. The 13 supported ones are Claude Fable 5.2, Claude Mythos 5.2, Claude Fable 5.1, Claude Mythos 5.1, Claude Fable 5, Claude Opus 5.6, Claude Opus 5.5, Claude Opus 5, Claude Opus 4.8, Claude Sonnet 5.6, Claude Sonnet 5.5, Claude Sonnet 5, and Claude Haiku 5.5. Claude Mythos 5 is the one Claude API model that is missing. Next, check the operation: async tools work with InvokeModel and not with Converse. Finally, check where you deploy, because bedrock-runtime doesn't offer the feature in AWS GovCloud.